Every row on the screen carries the same notice, including rows where nobody at the ski-pass app ever wrote a note. The developer guesses either that her permissions are too low or that one bad row needs removing.

Neither guess is a safe basis for action. On the Security posture page in claude.ai, the message "This attestation may have a comment that couldn't be loaded." appears on every attestation (a value saved on a control), whether or not that attestation has a comment. It does not depend on role, so an Owner might get it as well.

Removing a row is risky. Clearing an attestation might not end the message, which can remain on all the others, and it deletes any comment on the cleared attestation with no undo. She should reload and try again, then contact the Anthropic account team if the message stays.